A backend developer at an online retailer has trace data flowing with default settings and asks which parts of that export he can tune.

In the public beta Anthropic Terraform provider, the `anthropic_beta_telemetry_destination` resource defines an OpenTelemetry destination, and its `traces` attribute holds the trace settings. There are four arguments, all optional. `content_mode` (String) sets what the exported spans contain. `enabled` (Boolean) sets whether the destination receives traces. `endpoint_url` (String) is the full URL of a collector's traces endpoint on a path other than `/v1/traces`. `max_content_bytes` (Number) is the most bytes of content that one exported span can contain.

```terraform
traces = {
  content_mode = "metadata_only"
  enabled      = true
}
```

He writes only the arguments he needs. If he leaves `traces` out, every setting takes its default.